Rapid advances in AI mean that real AI literacy calls for adaptability, a willingness to experiment and bigger thinking about what can be done. A scientist can practice this by seeing directly how far today's AI reaches and by expanding one of their own ideas into something more ambitious. That work makes up "Find the edge of Claude's evolving capabilities" in AI Fluency for Scientists, a Claude Academy course in beta.